A plugin install in Claude Code that gives only the plugin's name may search old catalogs. From the shell, `claude plugin install <name>` uses the marketplace catalogs already on your machine and doesn't refresh them first. In a session, `/plugin install <name>` refreshes a marketplace only if its auto-update is on. To have Claude Code refresh a specific catalog ahead of the lookup, add its name after an `@`, as in `/plugin install <name>@<marketplace>`.